The MCP App view opens in Claude, the `<iframe>` shows no website, and Claude displays no message. This is what a user sees when Claude has blocked an embedded site's origin for a directory connector, a connector with a listing in the Connectors Directory. Since Claude says nothing to explain the missing site, developers who embed a website should build a fallback into the view.